**Q: My usual Claude helper calls `client.messages.create` with `max_tokens=8192`. Surely that's plenty for narrating a deck of under 30 slides?**

It may well fall short. In the Claude Cookbook example, which uses `claude-sonnet-5-5` and asks for excruciating detail on every page, a full narration of a 27-page deck runs well past 20K output tokens. The Cookbook's own helper also uses 8192, so the narration call bypasses it and sets `max_tokens=32000`.

That call streams the response as well, because the Anthropic Python SDK requires streaming for requests this long. It may take a few minutes to run. With `messages` holding the PDF and narration prompt:

```python
with client.messages.stream(model="claude-sonnet-5-5", max_tokens=32000, messages=messages) as stream:
    narration_response = stream.get_final_message()
```